**I already have an Anthropic API key sitting in my password manager. Does the `ant` command-line tool need a login step, or can it just use the key?**

No login is needed. The `ant` CLI, which exposes every Claude API resource as a shell subcommand, authenticates with a static API key when `ANTHROPIC_API_KEY` is set in the environment:

```sh
export ANTHROPIC_API_KEY="<your key>"
ant models list
```

That variable sits first in the CLI's credential order, so it beats other sources. Keep this in mind if you later create a profile with `ant auth login`: a leftover exported key overrides the profile until you unset it. From `ant` 2.17.0, a profile passed with `--profile` is the exception. `ant auth status` shows which source won.